**A pairing session after an SDK upgrade**

Two engineers are looking at a branch that upgrades `anthropic`, the Anthropic Python SDK for the Claude API, to its latest release. Only the minor number changed.

**Dana:** Two odd results. On the build server, the type checker flags lines I didn't touch, though the tests pass. On my laptop, the new feature I upgraded for isn't there.

**Ravi:** Those probably have separate causes. Take the type errors first. The package generally follows SemVer, Semantic Versioning, so you'd expect breaking changes in major versions. It makes exceptions, though, and certain backward-incompatible changes may arrive as minor versions.

**Dana:** Including type changes?

**Ravi:** Yes, when the change only affects static types and doesn't break runtime behavior. Type errors alongside passing tests fit that description, so I'd look at our annotations.

**Dana:** Then why is the feature missing locally?

**Ravi:** If you've upgraded to the latest version and expected features don't appear, your Python environment is likely still using an older version. Ask the interpreter that runs your app:

```python
import anthropic

print(anthropic.__version__)
```

**Dana:** It prints the release I had before the upgrade.

**Ravi:** So the build server has the new release, which accounts for the type errors there, and this environment has the old one, which accounts for the missing feature. That line reports the version being used at runtime. Install the upgrade into this environment, print the version again, and confirm that it matches before you test the feature.